Moving a Messages API integration off the Claude API and onto a cloud platform keeps unbuffered, unvalidated delivery of tool input within reach. Besides the Claude API itself, it is offered on Microsoft Foundry, Claude Platform on AWS, Amazon Bedrock, Amazon Bedrock (bedrock-runtime), and both the Google managed and the Anthropic managed forms of Claude Models on Google Cloud. The accumulated input may be invalid JSON on any of them. The feature shared by these seven platforms is fine-grained tool streaming.